**Our dashboard counts every `end_turn` as a completed task, yet the numbers include jobs that users cancelled. What gives?**

`end_turn` covers both cases. When a Claude Managed Agents (beta) session stops and waits for input, it emits `session.status_idle`, and that event's `stop_reason.type` says why. A turn that the agent finished on its own reports `end_turn`, and a turn that you stopped with a `user.interrupt` event reports `end_turn` too. The field can't separate them.

To label cancelled jobs, look at the other events. When an interrupt takes effect, the `user.interrupt` event appears on the session's stream and the interrupted turn then ends with `session.status_idle`. A dashboard that tracks the interrupt event alongside the idle event can count those turns separately.